There is no need to create a fresh session just because grading has finished in Claude Managed Agents (beta). A developer with follow-up questions about the deliverable can keep talking in the existing session, and a developer with another rubric-graded goal can assign it there too, with the earlier work retained as history. These two paths, available after the final outcome evaluation, are continuing as a conversational session and starting a new outcome.